A school-district software vendor gives its homework-helper team a separate Claude workspace. An engineer fetches that workspace's throughput ceilings and sees only the one cap someone set by hand, with none of the company-wide values that also apply.

This is the default of the workspace endpoint in the Rate Limits API, part of the Claude Admin API. It returns overrides only, meaning values stored on the workspace itself. Passing `include_inherited=true` adds the values inherited from the organization.

Every limit value on this endpoint carries a `source` field saying where `value` comes from. An override has `{"type": "workspace"}`, and an inherited value has `{"type": "organization"}`. Without `include_inherited=true`, `source.type` is always `workspace`. With it, the engineer can use `source.type` to mark which ceilings the team set and which came from the organization.